A support assistant with a 1,200-token prompt and many simple turns had two reasons to look at the model released on May 28, 2026. Its prompt cleared the 1,024-token caching minimum, a threshold set lower than on Claude Opus 4.7. With adaptive thinking enabled, reasoning also ran only on the turns that required it, so fewer thinking tokens were wasted than on Claude Opus 4.7 at equal effort. Both changes belonged to Claude Opus 4.8 (`claude-opus-4-8`).